**We're a polyglot shop with Python, TypeScript, C#, Go, PHP and Ruby. What does each team install for Claude Platform on AWS?**

Each of those languages needs one command to get the beta SDK client for Claude Platform on AWS:

```bash
# Python
pip install -U "anthropic[aws]"
# TypeScript
npm install @anthropic-ai/aws-sdk
# C#
dotnet add package Anthropic.Aws
# Go
go get github.com/anthropics/anthropic-sdk-go/v2/aws
# PHP
composer require anthropic-ai/sdk aws/aws-sdk-php
# Ruby
gem install anthropic aws-sdk-core
```

The packaging differs between ecosystems. Python uses the `aws` extra of the `anthropic` package, while TypeScript, C# and Go each name an AWS-specific package. PHP and Ruby install two packages together: the Anthropic SDK and an AWS library, which is `aws/aws-sdk-php` for PHP and `aws-sdk-core` for Ruby.